**`ResultMessage` in a dynamic workflow run (Python Agent SDK)**

`ResultMessage` arrives once per turn in the Python Agent SDK's `query()` stream. A Claude Code dynamic workflow, which is a JavaScript orchestration script that Claude writes and the Workflow tool's runtime executes in the background, takes more than one turn: the launch is one turn and the completion is another. The stream therefore yields a `ResultMessage` for each, and the last one carries the final result. Overwrite `msg.result` and `msg.total_cost_usd` each time, then report after the loop ends.

```python
info = {"result": None, "cost_usd": None}
async for msg in query(prompt=prompt, options=options):
    if isinstance(msg, ResultMessage):
        info["result"] = msg.result
        info["cost_usd"] = msg.total_cost_usd
print(info["result"])
```